**Can I add a GitHub repo for Claude Tag straight from a channel's settings page instead of going through the GitHub page?**

Yes, and the same route works for a workspace's page. In Claude Tag admin settings, open the workspace's or channel's page from the **Channels** tab. Under **Claude's access**, click **Add**, select **Repository**, pick the repository on the **Repositories** tab, and click **Add**. The page offers the repositories that the Claude GitHub App's installations reach, including ones that no bundle holds. Granting repositories requires the **Owner** role or the **Claude Tag Admin** permission. A channel manager can also add repositories to their own channel, limited to those their GitHub account is an admin of.